A veterinary clinic chain's developer finds `served_version_pinned: true` on the appointment-notes plugin, although the team's scripts only ever upload files. She wants to know what froze it and how to switch it back.

In the Claude Enterprise Plugins API, that flag means the organization-owned plugin is pinned: held on a chosen version. Three actions cause it. Someone chooses a version with `POST /v1/organizations/plugins/{plugin_id}`, an administrator chooses a version in claude.ai, or a member or administrator publishes a version into the plugin and the publish goes through. If her scripts never sent the first request, one of the other two happened.

Switching back is impossible, because a pinned plugin cannot be unpinned. The pin can move, though: any of the three actions pins the plugin again, to the same version or another. The API call needs an Enterprise Admin API key and accepts the `write:plugins` scope.